An hour and a half is the listed time for the Claude Academy course aimed at faculty, instructional designers, and education leaders. Those 1.5 hours cover 4 lessons and 1 quiz on applying the 4D AI Fluency framework to course design, learning materials, and teaching practice. The course with this format is AI Fluency for educators, part of the Claude for higher education collection.